"I blocked deletes, so how was it shelved?" asks the maintainer of a coding-bootcamp grader. A teaching assistant archived the environment behind the grading agent, despite an AWS IAM deny on `aws-external-anthropic:Delete*`.

Claude Platform on AWS treats the two operations as separate actions. `DeleteEnvironment` authorizes `DELETE /v1/environments/{id}`, while `ArchiveEnvironment` authorizes `POST /v1/environments/{id}/archive`, and `Delete*` does not match the second name. Blocking every write route under `/v1/environments` takes five denies:

```text
aws-external-anthropic:CreateEnvironment
aws-external-anthropic:UpdateEnvironment
aws-external-anthropic:ArchiveEnvironment
aws-external-anthropic:DeleteEnvironment
aws-external-anthropic:ProcessEnvironmentWork
```

`CreateEnvironment` covers `POST /v1/environments`, and `UpdateEnvironment` covers `POST /v1/environments/{id}`. `ProcessEnvironmentWork` is the action self-hosted sandbox workers use on work items, and the `Create*`, `Update*`, `Delete*` and `Archive*` wildcards all miss it.